**Worked example: checking a sign-up form with Kapture Browser Automation**

Suppose a developer wants an AI assistant to try out a sign-up form on a website and report what happens. Kapture Browser Automation suits the job because it enables assistants like Claude to control a web browser through a Chrome DevTools extension. It serves as a bridge between browser automation and MCP clients, which are clients of the Model Context Protocol. Each stage of the check draws on a feature that Kapture's marketplace listing names.

**Reaching the page.** Kapture can navigate and control browser tabs, so the assistant brings a tab to the sign-up page.

**Finding the fields.** Kapture extracts DOM content (the document object model, which is the page's structure) and queries elements. With this the assistant locates the inputs and the submit button.

**Entering values.** Filling forms and input fields is a listed feature, and the assistant uses it to complete each field.

**Submitting.** Clicking, hovering and otherwise interacting with page elements are supported, so the assistant clicks the button.

**Watching for messages.** Because Kapture monitors console logs in real time, the assistant can follow what the page logs during the submission.

**Recording the result.** Screenshots can cover a page or a specific element. The assistant might capture the page as a whole, or only the element that displays the confirmation or error text.

Taken together, the stages use all four activities that the listing attributes to Kapture: navigating pages, interacting with elements, capturing screenshots and extracting information from websites.